**Where a directory connector declares its trusted links**

A developer who wants certain destinations to open from an MCP App without Claude's confirmation modal declares them in the connector's Connectors Directory listing, either at submission or in a later update. Claude then lets `ui/open-link` requests to those destinations through, provided that each follows a real user gesture. The place in the listing where these entries go is the **Allowed link URIs** field.